Suppose a senior manager at a large firm hears that one team has built a helper that turns questions into finished slide decks, and wants to know whether such a thing stays with the team that made it or reaches the rest of the leadership. At PwC it was handed outward. Ussama Baggili, the partner who leads PwC's legacy and mainframe modernization practice, told Anthropic that his team built what is essentially an executive assistant in Claude Code by systemizing proposals and offerings with Claude skills and plugins; he says it returns PwC-branded decks in minutes. His team then shared it: "We also started providing it to our leaders so they could use it across the organization." The stated purpose was use throughout PwC, beyond the team that created it.